**A chat interface that fills in reasoning first, then the reply**

Picture a chat window built on the Claude API with `claude-opus-5-5`, a model that supports thinking (reasoning through a problem before answering). A user asks a hard question, a summarized account of Claude's reasoning appears piece by piece, and the answer follows it. Showing that text adds nothing to the bill and hiding it saves nothing, since the charge is the same for every `display` value. What the user reads won't match the billed `usage.output_tokens`, which covers the full reasoning. Delivering the summary as it arrives, ahead of the answer, is called streaming thinking summaries.